Does a Bundle credential that your API calls can't edit also confine Claude to read operations? Not for that reason. In Claude Tag, the API's power to update or delete a credential is a separate matter from what Claude can do with it. The Claude Tag API, which is in beta and open to Claude Enterprise organizations only, reports just the first of these. It does so through the field `read_only`, whose `true` value marks a credential that people change and delete in claude.ai.